Before choosing a cloud, the team behind a crossword-hint app wants to confirm that hints can appear progressively on screen wherever they deploy and whichever Claude model they pick.

Message streaming through the Messages API is available on every Claude model. A request sets `"stream": true`, and the response arrives incrementally as server-sent events (SSE). The supported platforms are:

- Claude API
- Amazon Bedrock
- Amazon Bedrock (`bedrock-runtime`)
- Claude Platform on AWS
- Claude Models on Google Cloud (Anthropic managed)
- Claude Models on Google Cloud (Google managed)
- Microsoft Foundry

One entry carries a caveat. Amazon Bedrock's `bedrock-runtime` endpoint offers streaming for all models, but it does not stream plain server-sent events. Should the team pick that endpoint, any client code that reads raw SSE lines such as `event: content_block_delta` can't assume that format.